**Questions and answers: what Claude is told in Claude Code 2.1.359**

Four improvements in Claude Code 2.1.359 (January 5, 2027) changed the information that Claude works from.

**Does WebFetch report who wrote a page and when?**
Yes. WebFetch is the tool that fetches web content for Claude, and the release improved it to include the authors and dates of a page.

**What does it return for a YouTube video?**
It began including four details: the video's channel, date, length and description.

**What changed when Claude writes structured outputs code?**
Structured outputs means model output that is meant to match a schema. The `/claude-api` skill's guidance on the topic was improved, so code for Opus 5.6 and Sonnet 5.6 retries when the output doesn't match the schema. The change named those two models.

**What does Claude know about hooks when it writes one?**
The `/update-config` command began listing every hook event along with its input fields and what each exit code does. The purpose was to improve the hooks that Claude writes for you.

**If a response is flagged partway through, does the next model start blind?**
No. After a flagged response, Claude Code can fall back to another model, and from this release the fallback model is told which tool calls had already started.

**Does that rule out duplicate tool calls?**
It does not. The fallback model is less likely to repeat those calls, but a repeat remains possible.